A small startup selling a code-migration tool has sent all of its Claude traffic through the Default Workspace since its first prototype. Now it wants to extend Anthropic's safeguards program to a large customer, and the simplest plan seems to be flipping the setting on the workspace it already has. Anthropic refuses the change.

The Default Workspace is the obstacle. On Claude Platform, Enterprise Frontier Safeguards (EFS) can't be turned on for the Default Workspace, and Anthropic Human Review can't be turned off there either. A platform that offers EFS to its customers has to use a workspace other than the Default Workspace for both changes. The startup should make the change on a different workspace. The Compliance API must also be on, because Anthropic refuses the same two changes while it is off.